The `expiresInSeconds` value on `FileUploadParams` is a one-time decision in the Claude Java SDK. It sets when a file in the Claude Files API expires, the seconds are counted from the upload, and the value can't be changed later. The lifetime therefore has to be settled before the file is sent. Expiry isn't a guaranteed-deletion control. The call uses `client.files()` with no beta header, which needs SDK 2.56.0 or later.

```java
FileMetadata temporary = client.files().upload(
    FileUploadParams.builder()
        .file(Paths.get("/path/to/doc.pdf"))
        .expiresInSeconds(86400L) // can't be changed later
        .build());
```